Claude Tag's access follows the channel, not the person: the Slack channel a user is in decides what @Claude can reach. If an access probe fails in a thread, the likely cause is that the channel lies outside the scope of the access bundle, the service-account credentials an Owner provisioned. The On-Call Kit applies the same rule to its optional weather routine. Both the channel that the routine posts to and the Slack canvas holding its report page must be inside the bundle's scope.